The beta header `output-300k-2026-03-24` raises output to as many as 300k tokens on the Message Batches API. The models it covers are Claude Opus 5.5, Opus 5, Opus 4.8, Opus 4.7, Opus 4.6, Sonnet 5.5, Sonnet 5, Sonnet 4.6 and Haiku 5.5. Claude Mythos 5.2 and Claude Fable 5.2 are not among the listed models, and neither are Claude Opus 5.6 and Claude Sonnet 5.6.